**Glossary: five terms for Google Cloud federation to the Claude API**

These terms come up when a Google Cloud workload uses Workload Identity Federation to trade a Google-signed identity token for a short-lived Claude API access token.

**Metadata server.** The endpoint at `http://metadata.google.internal` that signs tokens for a workload's attached service account. Access to it is what lets Cloud Run, Cloud Functions, App Engine, Compute Engine (GCE), and Google Kubernetes Engine (GKE) with Workload Identity take part. A workload sends `GET` to `/computeMetadata/v1/instance/service-accounts/default/identity` with the header `Metadata-Flavor: Google` and the query `audience=https://api.anthropic.com&format=full`.

**Audience.** The value the workload asks to have in its token. It should equal the one registered on the Anthropic side, for example `https://api.anthropic.com`, and it shows up as the `aud` claim.

**`sub` and `email`.** Two claims that identify the Google service account. The first is an opaque numeric unique ID, such as `104892...`. The second is the readable address, such as `inference-worker@my-project.iam.gserviceaccount.com`. The token also carries `iss`, `aud`, `azp`, `email_verified` and `exp`.

**Federation rule.** The Anthropic resource that matches a token's claims to an Anthropic service account. For a Google service account, match on `sub` and `email` together.

**`condition` matcher.** A part of a federation rule that holds a Common Expression Language (CEL) expression. It can scope access to a specific GKE cluster or node pool, using the `google.compute_engine.project_id`, `google.compute_engine.zone` and `google.compute_engine.instance_name` claims that a `format=full` GKE token includes. An example is `claims.google.compute_engine.project_id == "my-project"`.